**Does `max` effort make computer use more accurate?**

*I set effort to `max` on Claude Sonnet 4.6 because I figured more is better for clicking the right things. Good call?*

Not for UI tasks. For the `computer_20251124` computer use tool on Claude Sonnet 4.6 and Claude Opus 4.6, Anthropic's internal benchmarking suggests avoiding `max`: it adds token cost without improving accuracy on this kind of work. The suggested default `effort` on both models is `medium`, which gave the best ratio of accuracy to cost.

These two models support computer use only through the `computer_20251124` tool version, and it requires a beta header. Check the model before reusing the setting elsewhere, because the suggested default for Claude Opus 4.7 with that same tool is `high`.